**Focus modes, notification summaries, and battery optimization**

Focus modes and notification summaries on iOS can suppress or delay push notifications from Claude Code Remote Control. To review them, check **Settings > Notifications > Claude** on the device. On Android, aggressive battery optimization can delay delivery of the same notifications. The remedy there is to exempt the Claude app from battery optimization in system settings. Both are checks to make when notifications from a Remote Control session don't arrive.